A backend developer wants a Claude Code rule that looks at two things together: which file is being edited, and what text is being added to it. One regex is not enough. In the hookify plugin (anthropics/claude-plugins-official), a rule with multiple conditions uses a `conditions` list in its frontmatter instead of a single `pattern`. Each condition has a `field`, an `operator` and a `pattern`. The `/hookify` command gives this template:

```markdown
---
name: {rule-name}
enabled: true
event: file
conditions:
  - field: file_path
    operator: regex_match
    pattern: \.env$
  - field: new_text
    operator: contains
    pattern: API_KEY
---

{Warning message}
```

With `event: file`, the first condition tests the file path against the regex `\.env$`, and the second tests whether the new text contains `API_KEY`.